**Capturing raw meeting audio in a Windows C++ application**

To receive raw audio from a Zoom meeting in a native Windows program, a developer needs a header, a delegate class and a subscription call. The header is `<rawdata/rawdata_audio_helper_interface.h>`. The delegate is a class that inherits from `IZoomSDKAudioRawDataDelegate` and handles incoming audio. The subscription goes through the helper that `GetAudioRawdataHelper()` supplies. This recipe for the Zoom Meeting SDK for Windows comes from the partner-built Zoom plugin's zoom-meeting-sdk-windows skill.

```cpp
#include <rawdata/rawdata_audio_helper_interface.h>

class ZoomSDKAudioRawDataDelegate : public IZoomSDKAudioRawDataDelegate {
    // audio callbacks
};

IZoomSDKAudioRawDataHelper* audioHelper = GetAudioRawdataHelper();
audioHelper->subscribe(new ZoomSDKAudioRawDataDelegate());
```